With the LeanData MCP, a plugin listed in the Claude marketplace, admins can build and modify LeanData pools by talking to Claude. Pools can be created, copied and deleted. Five things about a pool can also be edited through the plugin: its settings, its distribution, its capping, its membership rules and its pool managers.